# Worked example: shaping a subagent's MCP tools in the Python Claude Agent SDK

Suppose an application knows two MCP servers, `tickets` and `deploy`. A `triage` subagent (a separate agent instance spawned by the main agent) should gain the first server and lose every tool from the second.

**Step 1: pick a starting tool set.** An `AgentDefinition` that omits `tools` inherits every tool available to subagents. Supplying `tools` narrows availability to the listed names, though a listed tool is not thereby pre-approved. Here `tools` is omitted, and the example subtracts from the inherited set instead.

**Step 2: add a server.** `mcpServers` accepts server names or inline config objects. Its entries are added to any MCP servers that the agent inherits.

**Step 3: subtract.** `disallowedTools` takes tool names to remove, and it also understands server-level patterns:

| Pattern | Removes |
| :- | :- |
| `mcp__deploy` | every tool from the `deploy` server |
| `mcp__deploy__*` | the same set |
| `mcp__*` | every MCP tool from any server |

The last pattern would be wrong here, because it covers `tickets` as well.

**Step 4: choose memory.** The optional `memory` field names a memory source: `'user'`, `'project'` or `'local'`.

```python
from claude_agent_sdk import ClaudeAgentOptions, AgentDefinition

options = ClaudeAgentOptions(
    allowed_tools=["Read", "Grep", "Agent"],
    agents={
        "triage": AgentDefinition(
            description="Sorts and summarizes incoming bug tickets.",
            prompt="You triage bug tickets.",
            mcpServers=["tickets"],
            disallowedTools=["mcp__deploy", "Bash"],
            memory="project",
        )
    },
)
```

The code mixes two spellings on purpose. `ClaudeAgentOptions` uses `allowed_tools`, while multi-word `AgentDefinition` fields such as `mcpServers` and `disallowedTools` remain camelCase in Python to match the wire format.